An auditor reviewing a Slack channel's Claude Tag settings may need to tell a value that the organization chose in its Slack defaults from one that is simply built in. The Claude Tag API, in beta for Claude Enterprise organizations only, makes the distinction in the `type` of each object in `sources`. The organization's Slack defaults appear as `slack_default`, and the built-in default appears as `default`. There's no ID to look up for either one, because these two types have no ID field.